Tee-time software for a group of golf courses is written in C#, and members keep emailing free-form requests to reschedule. A developer wants Claude to read those emails, with access granted through the AWS roles the application already has and charges billed through AWS.

Claude Platform on AWS gives him that: Anthropic operates the service, while SigV4 authentication, IAM access control and Marketplace billing come from AWS. The C# package is `Anthropic.Aws`:

```bash
dotnet add package Anthropic.Aws
```

The client class is `AnthropicAwsClient`:

```csharp
var client = new AnthropicAwsClient();
```

Two values must be available to the client, and neither falls back to a default: the AWS region (`AWS_REGION`) and the Claude workspace ID (`ANTHROPIC_AWS_WORKSPACE_ID`). From there the developer uses the client exactly as he would the first-party one, naming models with bare IDs such as `claude-sonnet-5-6` and no `anthropic.` prefix.